**I spent ages writing really detailed instructions for my customer-inquiry automation. Surely I don't need to test it much if the instructions are that thorough?**

You still need to test it, and more than once. The AI Fluency for Small Businesses course on Claude Academy teaches that real-world testing reveals gaps your written descriptions miss. Its advice is to test iteratively with real examples, which is how you practice Discernment, one of the four dimensions of the 4D Framework alongside Delegation, Description and Diligence. For your setup, real examples means inquiries that customers have actually sent. Run them through the automation, look at what comes back, fix the gaps that show up in your descriptions, and test again.